A manufacturer on Claude Enterprise already operates its own AI security server. Employees use claude.ai, Cowork, and Claude Code, and the platform engineer wants that server to approve or reject prompts before Claude works on them, without building a separate gateway for each app.

Inference hooks do this. They have been in beta for Claude Enterprise organizations since August 5, 2026. The engineer points Claude at the organization's AI security server. From then on, each governed prompt across claude.ai, Cowork, and Claude Code is held until the server returns an allow or deny verdict, and inference waits for that verdict.

Requests to the server are signed. Failure handling is configurable, so the engineer chooses how failures are treated. Every denial is recorded in the compliance Activity Feed, which gives the team a record of blocked prompts.